**When the person clicking isn't the person signing**

The developer behind a wholesale bakery ordering app plans to click through the AWS screens himself, then carry his laptop down the hall so that the operations director can finish. She happens to be working from home that day.

That plan fails because of how the console route works for zero data retention (ZDR) access on Amazon Bedrock. Requesting access in the Amazon Bedrock console opens the Anthropic Verification Portal in the developer's own browser, and an admin who can accept the terms has 10 minutes to link the AWS account in that same browser.

Since the admin is someone else, the AWS CLI is the right route. The developer runs `aws bedrock start-trusted-access-program-account-application --program-identifier anthropic-zdr-platform --region us-east-1`, places the returned `applicationToken` in the portal link, and sends her that link as a secret. It works for an hour.